**Q: I'm building a Python app and want Claude running inside it, with my code seeing every message. Should I shell out to the Claude Code CLI and read `/export` files?**

Use the Agent SDK. It is the interface for embedding Claude in a TypeScript or Python app, and it lets your code receive each message programmatically. Claude Code's `/export` command is a poor fit because it produces a rendered transcript for a person to read.

The CLI interfaces suit other triggers. `claude -p` with `--output-format json` or `stream-json` captures the result of a single non-interactive run, and `claude -p --resume` asks an existing session a follow-up question. For an app that handles messages in its own Python or TypeScript code, the Agent SDK is the match.